A podcast-transcript editor tags each Claude request with the `anthropic-user-profile-id` header for the studio it serves. A stray API key went out in place of the studio's token, and the charges reached the developer's account despite the header.

That is the defined outcome in Linked billing, part of the Claude Platform OAuth beta, where each linked customer has an OAuth access token that bills only them. For a request that goes out with an API key instead:

| The request carries | Result |
|---|---|
| The header and `bill_to: "user_profile"` | It fails, or it bills the customer the header names |
| The header alone | Anthropic bills you |
| Neither | Anthropic bills you |

The header is insufficient without the billing setting. The developer adds `billing_policy` with `bill_to: "user_profile"` and the `user-profiles-billing-2026-10-01` beta header to each request, alongside `anthropic-user-profile-id`.